**What does the server-side registration look like for an MCP App widget that blends into Claude? A TypeScript example would help.**

Import `registerAppResource` and `RESOURCE_MIME_TYPE` from `@modelcontextprotocol/ext-apps/server`, then return the widget's HTML with its `_meta.ui` settings:

```ts
import {
  registerAppResource,
  RESOURCE_MIME_TYPE,
} from "@modelcontextprotocol/ext-apps/server";

registerAppResource(server, "My Widget", "ui://my-app/widget.html", {}, async () => ({
  contents: [
    {
      uri: "ui://my-app/widget.html",
      mimeType: RESOURCE_MIME_TYPE,
      text: widgetHtml,
      _meta: {
        ui: {
          prefersBorder: false,
          csp: { resourceDomains: ["https://assets.claude.ai"] },
        },
      },
    },
  ],
}));
```

Here `widgetHtml` is the bundled HTML string of your widget. `prefersBorder: false` keeps the host from wrapping it in a bordered card, and the `resourceDomains` entry lets the `applyHostFonts` helper load Anthropic Sans. Origins in `resourceDomains` are also added to `script-src` and `style-src`, so list only ones you trust to serve executable code.